A developer at a market research firm runs an agent that compiles competitor reports overnight. Some runs wander into hours of searching, so she wrote a cron job that tallies token counts every ten minutes and kills anything that looks expensive. The job lags, and it misses search charges entirely.

Claude Managed Agents has this ceiling built in. A session, meaning one stateful run of an agent, can be given an optional session budget when it is created. The budget is a hard spend cap that the platform enforces itself. The platform continuously prices everything the session consumes at public list rates, a running total called the session's list cost, and it stops issuing new model requests once that total reaches the cap. To use it, she passes a `budget` field in the call that creates the session. Her polling job is no longer what limits the spend.